**Q: I'm planning to have my MCP server send webhook events to Claude Code. That should work, since Claude Code supports Events?**

Claude Code supports the Events extension of the Model Context Protocol (MCP), but not by webhook. The community-maintained MCP Extension Support Matrix lists Claude Code with poll and push, and an entry that names delivery modes means the client supports only those. Plan for poll or push delivery instead.

Events (`io.modelcontextprotocol/events`) lets a client subscribe to upstream events, with poll, push and webhook as the three possible modes. It is opt-in, so your server and the client must both declare it in the `extensions` field of their capabilities. Most Events implementations in the matrix predate SEP-3415 reaching Final and track the draft specification.